The upgrade looked finished at an auction house: the new server started, and the lot-description agents opened sessions. Then every step that relied on a saved login failed. The team had come from release 0.14.0 without an encryption key and had added one for the upgrade.

This is expected in self-hosted Claude Managed Agents. Releases after 0.14.0 need the database setting `CMA_STORE__CREDENTIALS_ENCRYPTION_KEY` in order to start, but setting it isn't enough for a deployment that had no key before. The stored credentials don't work until this command runs after the upgrade:

```bash
cma-server reseal
```

The step applies to upgrades from 0.14.0 or earlier where no encryption key existed. The auction house adds it to the runbook after the new release has started.